A bug-report triage bot for a mobile game got a new Claude prompt, and its developer stores the improvement over the original as a lone number with a hand-set "better" flag.

The hillclimb state schema v2, which defines the `state.json` behind `report.html`, records such a comparison as a `PairedDelta`:

```ts
{
  mean:  number,
  ci_lo: number, ci_hi: number,
  n:     number,
  significant: boolean,
}
```

Here `mean` averages the per-case differences, `ci_lo` and `ci_hi` bound a Wald confidence interval over those differences, and `n` counts cases present in both variants. The flag follows a rule: `significant` means the interval excludes zero. An interval from 0.02 to 0.11 qualifies, while one from -0.03 to 0.09 does not. These objects sit in a variant's `paired` field by split and metric id, and the renderer uses `significant` to gate cell heat-tinting.